**npm commands for the Customer Support Agent quickstart**

The Customer Support Agent in anthropics/claude-quickstarts is a Claude-powered support system with access to a knowledge base. The repository's CLAUDE.md lists these commands for it, and notes that build variants are in package.json.

```bash
npm install          # install dependencies
npm run dev          # dev server, full UI
npm run dev:left     # left sidebar
npm run dev:right    # right sidebar
npm run dev:chat     # chat only
npm run lint         # lint
npm run build        # build, full UI
```